During a migration, a newsletter-editing service gave a publisher a fresh user profile and forgot the old one. Connecting the publisher's Claude organization now fails with `user_profile_already_linked`, described as `This organization already has an active connection`.

In linked billing, a beta feature of Claude Platform OAuth, an organization has one connection to an app at a time, so another profile is holding it. The developer opens the User profiles page at platform.claude.com/customers/user-profiles and looks for a profile of this publisher that shows as **Linked**. Anthropic doesn't display which organization a profile is linked to, so the developer confirms with the publisher that the linked organization is theirs.

Once the old profile turns up, there are two routes. The service can bill the publisher through it, or unlink it and send the publisher to approve again with the profile that was refused.